**Decision guide: which Rust call fits the Managed Agents event in front of you**

Events from Claude Managed Agents can reach a Rust program over a session's live stream, from the session's stored history, or as a webhook delivery to your server. The Anthropic Rust SDK has a beta method for each case, and each one adds its own beta header. In the table, `events` stands for `client.beta().sessions().events()`.

| Situation | Call |
|---|---|
| Follow a session from now on | `events.stream(&session.id)` |
| Read what already happened in a session | `events.list(&session.id).auto_pager()` |
| Resume after the stream dropped | both of the above, skipping handled event IDs |
| Check an incoming webhook delivery | `client.beta().webhooks().verify(&body, &headers)?` |

**When the stream dropped.** Reopening it is not enough, because a new stream delivers only events that come after it opens. The events from the gap are in the history. Work in this order:

1. Open the stream again with `events.stream(&session.id)`.
2. Read the history with `events.list(&session.id).auto_pager()`.
3. Pass over every event whose ID you have already handled, so that nothing is acted on twice.

**When a webhook arrives.** Let `verify` produce the event. It returns the parsed event after checking the delivery's signature and its timestamp. Two inputs must be right. The `body` argument has to be the raw request body, so capture it before any JSON parsing. The signing secret has to be available to the client: `Client::from_env()` takes it from `ANTHROPIC_WEBHOOK_SIGNING_KEY`.

**When you use a cloud platform's client.** Only `platforms::aws` and `platforms::google_cloud` offer these methods.